**Which part of the KYC Screener agent writes files, and where does the output land?**

Writing belongs to `escalator`, which the KYC Screener managed-agent template in Anthropic's `anthropics/financial-services` repository designates as the Write-holder. It carries three tools, `Read`, `Write` and `Edit`, and no connectors. It also stays away from the onboarding documents that the template treats as untrusted, so the tier able to write is separate from `doc-reader`, the tier that reads them. The file it produces is an Excel workbook at this path, where `<packet>` is a placeholder:

```
./out/escalation-<packet>.xlsx
```